For most Slack channels, an auditor reads the combined settings from the Claude Tag API (beta, Claude Enterprise organizations only) to learn what applies. One kind of channel breaks that assumption: a channel shared across workspaces in an Enterprise Grid. There, values that the API attributes to the channel or its workspace may not be the ones in effect. Claude might use only the organization-wide values set in claude.ai, known as the Slack defaults.